**How do I stop a Claude batch job that's already running? Using Python.**

Use the cancel endpoint of the Message Batches API, which works on a Message Batch that is still processing. In the Python SDK the method is `client.messages.batches.cancel()`. Its argument is the batch ID, the string beginning with `msgbatch_` that you received when you created the batch or that you can find by listing your batches. The call returns the batch object, so you can print it and inspect the batch's state right away.

```python
import anthropic

client = anthropic.Anthropic()

MESSAGE_BATCH_ID = "msgbatch_01HkcTjaV5uDC8jWR4ZsDV8d"

message_batch = client.messages.batches.cancel(MESSAGE_BATCH_ID)
print(message_batch)
```